**Get Bundle Target (Claude Tag, beta organization API)**

Get Bundle Target returns one Bundle Target, the entry that represents a Claude Tag Bundle's attachment to a Slack channel or Slack workspace.

```
GET /v1/organizations/claude_tag/bundles/{bundle_id}/targets/{target_id}
```

The endpoint returns 404 when `target_id` is the identifier of a Bundle Target that belongs to another Bundle. It also returns 404 when the Bundle Target was detached.